A karaoke-queue app shows "logged in via emailed code at 8:14 pm" on its account screen, reading the values from the latest ID token. After the first background renewal of a Claude account login, both values go blank and validation complains about a missing `nonce`.

Signing in with Claude, a Beta Service that can change, returns an ID token from a refresh when the refresh's scopes include `openid`. That token has the same `sub`, the person's stable identifier within the app, but no `nonce`, `auth_time`, `email_verified` or `amr`. The screen's values come from `amr` (how the person signed in) and `auth_time` (when), so the app should save them at sign-in. It must not check `nonce` on a refreshed token. In Python:

```python
if not from_refresh and claims.get("nonce") != sent_nonce:
    raise ValueError("nonce mismatch")
```